**Source type `"scim"` on RBAC Groups**

In the Claude API, the source type `"scim"` marks an RBAC Group that was provisioned by an identity provider. A group with this source type cannot be modified via the API. As a result, the Update RBAC Group endpoint (`POST /v1/organizations/rbac_groups/{rbac_group_id}`), whose job is to change a group's name, cannot rename it. The endpoint is part of the RBAC Groups API, which only Claude Enterprise organizations can use.